A cloud administrator, Chidi, is cleaning up unused resources and finds keys and buckets that nobody can place. He suspects some are attached to a customer who uses Claude through Google Cloud, and he wants to see what is set for that customer in each region.

His platform registers end customers as user profiles in the Claude API's beta User Profiles API. The Get Google-Managed Data Controls endpoint shows the settings for one profile:

```
GET /v1/user_profiles/{user_profile_id}/providers/google/data_controls
```

It returns the profile's encryption keys and storage buckets for Claude on Google Cloud's Agent Platform, with each region's status. Chidi fills in the customer's profile ID, reads the response region by region, and compares it with his cleanup list. Changes go through a `POST` to the same path.